Camille, a QA engineer, wants to read how Claude reasoned about a flaky test, but Claude Code shows only the answer. She also assumes that reasoning she can't see is free.

Claude Code collapses thinking output by default. `Ctrl+O` toggles verbose mode, which displays the reasoning in gray italic text.

Because Camille works interactively on the Anthropic API, one more step is needed. Such sessions receive redacted thinking blocks by default, so to have the full summaries available on expanding she adds this to her settings:

```json
{
  "showThinkingSummaries": true
}
```

Her assumption about cost is wrong. Every thinking token generated is charged, including those that stay collapsed or redacted, so hiding the reasoning saves nothing. On models with adaptive reasoning, where thinking is optional on each step, the effort level is the primary control for how much thinking happens.